A private equity associate has finished filling an Excel workbook with a target company's financials and wants to know what remains before it goes to the investment committee. The datapack-builder skill, part of the investment-banking plugin in Anthropic's financial-services GitHub repository, closes its workflow with two phases that cover this stage. The skill builds data packs, which are standardized Excel workbooks of financial data meant for investment committee review.

Phase 5, Quality Control and Validation, runs five groups of checks in order: data accuracy (Step 5.1), format consistency (5.2), structure and completeness (5.3), professional presentation (5.4), and documentation and assumptions (5.5). Phase 6, Final Delivery, follows with two steps: writing the executive summary and saving the workbook under the proper filename.